**Search first, edit second: the inventory in an `anthropic` Python SDK upgrade**

An upgrade of the `anthropic` Python SDK from 0.x to 1.x opens with an inventory, a search of the project for signal strings that mark code or configuration the new major version may affect. Literal signals are found with ripgrep in fixed-string mode, which prints line numbers alongside each match:

```bash
rg -n -F 'import httpx' src/ tests/
rg -n -F 'from httpx' src/ tests/
```

Virtualenvs, `.git`, build output and vendored code stay outside the search. These two particular commands list the modules that might hand `httpx` objects to the SDK, and they matter because 1.x moved its HTTP layer from `httpx` to the maintained fork `httpx2`.

Some signals live outside Python files. Version 1.x needs Python 3.10 or newer, so a 3.9 floor has to be found wherever it is declared: look for `requires-python`, `python_requires`, `python-version`, `py39` and `3.9` in manifests, CI configuration, `tox.ini`, `noxfile.py`, `.python-version` and any `Dockerfile`. The pins to change are the `anthropic` entries in manifests and lockfiles, plus `httpx-aiohttp` in either spelling (`httpx_aiohttp` is the other).

The editable territory is wider than the SDK call sites. Tests are updated and must still test something meaningful afterward. Documentation, README snippets and notebooks within the agreed scope are updated as well. Installed packages and vendored third-party code are never modified.

The saved list of hits does two jobs. While the work is under way, it is the checklist that drives the edits. Once the work is done, repeating the same searches provides the verification.